**Office hours notes: "my agent has thirty tools and the request fails"**

A student building a calendar agent on the Claude API had set `strict: true` on all thirty tools. That flag turns on strict tool use, the form of structured outputs that holds a tool's input to its schema. The API replied `Schema is too complex for compilation.`

We first confirmed which problem this was. A 400 error that rejects a schema over its contents is fixed by removing unsupported features and any nonstandard keyword that the error names, and most SDK helpers can transform a schema with unsupported constraints. The student's message concerned complexity, which has its own ordered remedies, also used when a request hits the complexity limits.

*First, fewer strict tools.* Keep the flag where a schema violation causes real trouble, such as `delete_event` and `send_invites`. Simple tools like `get_today` can depend on Claude's natural adherence.

*Second, flatter schemas.* The `create_event` tool nested location inside venue inside details, with optional fields at each level. Deep nesting combined with optional fields compounds complexity, so we lifted those fields toward the top where possible.

*Third, several requests.* If many strict tools remain, consider dividing them among separate requests or subagents, for example one for scheduling and one for notifications.

The student asked whether the model matters. On Claude 5.5 and earlier models there is an extra measure: reduce the optional parameters.

If the schema is valid and the trouble persists, the student will contact support at https://support.claude.com/en/articles/9015913-how-to-get-support and include the schema definition.